**`/plan` and the plan sidebar in Claude Code**

`/plan` can open Claude's plan in a sidebar in Claude Code v2.1.346 or later. The sidebar has display requirements in addition to the version: your session has to start in fullscreen mode, and the terminal has to be at least 110 columns wide. A session that doesn't meet both conditions doesn't show the sidebar. In sessions where `/plan` doesn't open a sidebar, prefixing a prompt with `/plan` enters plan mode.